`phase_started_id` is a field of the `workflow_run.phase_ended` event in Claude Managed Agents (beta) dynamic workflows. Use it to match a phase's end to its `workflow_run.phase_started` event, and don't rely on position. Phases themselves are told apart by `id`, since a phase's `name` isn't guaranteed to be unique. Phase events only indicate which phase is open; they don't say whether the phase's work finished. How the run ended is reported by the run's end event, `workflow_run.status_ended`.